According to the build-connector skill in Anthropic's Small Business plugin, the main weakness of a scheduled export (a file that a business tool emails or drops on a timetable for Claude to parse) is latency. A daily export cannot support anything that needs same-hour data. The skill directs Claude to tell the owner about this limit openly instead of leaving them to discover it on their own.